**Briefing: What the Paycor WISE Assistant Plugin Brings to Claude**

*What it is.* The Claude marketplace lists a plugin called Paycor WISE Assistant. Its function is to connect Claude to Paycor's workforce intelligence experience. WISE Assistant is Paycor's AI-powered assistant, which answers HR and payroll questions, helps users find workforce insights, and helps them complete Paycor workflow tasks.

*Its tools.* Six tools come with the plugin:

```
ask_wise
create_wise_upload_ticket
get_wise_file_status
upload_wise_file
upload_wise_workbook
get_wise_workbook_status
```

Every name contains "wise". Two names refer to a file (`upload_wise_file` and `get_wise_file_status`), two refer to a workbook (`upload_wise_workbook` and `get_wise_workbook_status`), and the remaining two are `ask_wise` and `create_wise_upload_ticket`.

*What Claude does with Paycor information.* The plugin's listing groups one set of uses under the heading "Turn information into understanding." With Paycor WISE Assistant connected, Claude can summarize and explain Paycor information that is available to it, with reports and process guidance given as examples. Claude can also help draft HR-related content, or transform such content, working from the information that is accessible. Both uses carry a condition: the summaries and explanations cover available Paycor information, and the drafting rests on accessible information.